The Aikido Security plugin for Claude Code is configured after installation with the `/aikido:setup` command, followed by the user's Aikido API key:

```
/aikido:setup your-api-key
```

The key comes from app.aikido.dev, where it is found under Settings → Integrations → IDE Plugins. The placeholder `your-api-key` is replaced with the actual key.